**Q: escalation-flagger vs. review-proposals in the commercial-legal plugin. What's the difference?**

One deals with a single contract change, and the other deals with the playbook itself, meaning your team's recorded contract positions. In the commercial-legal plugin of Anthropic's claude-for-legal repository, `/commercial-legal:escalation-flagger` is for a deviation that exceeds your authority: it routes the proposed change to the right approver along with a drafted ask. `/commercial-legal:review-proposals` is for pending playbook updates. When the plugin's deviation monitor has flagged positions to revise, this command lets you approve or reject those proposals. A user who can't sign off on a counterparty's change would run the first, and a user deciding whether a playbook position should be revised would run the second.